Sam keeps his editor area for code and prefers Claude in the VS Code sidebar. Still, clicking New session from a Claude editor tab always opened yet another tab, and he kept closing them.

Claude Code 2.1.275, released September 17, 2026, changed the VS Code extension's behavior here. With Preferred Location set to Sidebar, New session in a Claude editor tab opens in the sidebar instead of always creating another tab. Sam needs that setting on Sidebar for the change to apply.

A second change in the same release affects his habit of typing follow-ups early. A message sent while Claude is working waits at the bottom of the conversation until Claude starts on it, so a message still sitting there is one Claude hasn't begun.